A market research bot interviews shoppers for twenty turns, then alters its output settings on the final turn to produce a summary. That last request comes back as a 400 `thread_fingerprint_mismatch`.

The bot runs on a message thread, the Messages API beta that stores a conversation so later requests carry only new messages. This error says a request changed one of the thread's fixed fields, and it names the ones that differ, here `output_config`. These fields must be identical on every request:

- `model`, `tool_choice`, `thinking`
- `mcp_servers`, except each server's authorization token
- `context_management` and `output_config`
- the `skills` in `container`
- top-level `cache_control`
- the set of `anthropic-beta` values

The developer can either use one `output_config` from the first turn onward, or send the summary turn as a new create request (`"thread": {"type": "create"}`) containing the full conversation.